Instructors at a driving school want to read what an agent is about to enter in the lesson-booking program, while letting it look around freely. Their Python developer needs one function that knows which action is coming and what it contains.

The beta computer toolset in the Claude Python SDK takes a `confirm` callable for this. It receives a `BetaComputerConfirmContext`: `context.member` is the tool's name and `context.input.to_dict()` gives the input. In the TypeScript SDK these are `ctx.member` and `ctx.input`.

```python
from anthropic.tools.computer import BetaComputerConfirmContext

ASK_FIRST = {"type", "key", "hold_key"}


def confirm(context: BetaComputerConfirmContext) -> bool:
    if context.member not in ASK_FIRST:
        return True
    detail = shown(context.input.to_dict())
    return ask_user(f'Allow the "{context.member}" tool with this input?\n{detail}')


desktop = MyDesktop(display, confirm=confirm)
```

`MyDesktop` is the driver class that operates the desktop. The developer supplies `ask_user()`, which prompts a person, and `shown()`, which prepares the input for display. TypeScript passes the callable as `new MyDesktop(display, { confirm })`. Any tool outside `ASK_FIRST` is approved, including tools added later.